# Troubleshooting: a Claude Compliance API `DELETE` returns 403

**Symptom.** A delete call to Anthropic's Compliance API returns HTTP 403 with `error.type` set to `permission_error`.

**Is a scope missing?** Look for this message:

```text
Missing required scopes. Got: ['read:compliance_user_data'] Needed: ['delete:compliance_user_data']
```

Deleting chats, files, projects or code artifacts takes `delete:compliance_user_data`. Read access never implies it, a separation that stops read-only audit keys from deleting content. Create a new Compliance Access Key with the delete scope selected.

**Is something other than scope blocking it?** Two calls can be refused by an organization's compliance settings: `DELETE /v1/compliance/apps/projects/{project_id}` on a project in the new projects experience, and `DELETE /v1/compliance/apps/chats/files/{claude_file_id}` on one of that project's files. The two calls phrase their messages differently, so read `error.details.error_code`.

| What you see | Meaning | Action |
| --- | --- | --- |
| `organization_requires_own_api_key` | Only a key created in the project's organization can delete this kind of project. | Resend with a Compliance Access Key that covers only that organization. |
| `organization_compliance_restricted` | An organization that your key reaches does not allow this kind of project to be deleted through the Compliance API. | Do not retry. Contact your Anthropic representative if you need the content deleted. |
| No code, and a message beginning `Your API key can delete this kind of` | The key deletes only in its own organization, which does not hold the project. | Resend with a key that covers only the project's organization. |

**Does the project still exist?** The last two responses in the table cannot tell you. Both `organization_compliance_restricted` and the 403 without a code can arrive after a previous call has already deleted the project.